A platform engineer reviewing a colleague's build script wants to know which processor architecture the agent's container is supposed to target. The script was adapted from Anthropic's Long-Horizon Coding Agent demo, an archived re:Invent 2025 project that builds full-stack applications from GitHub issues using AWS Bedrock AgentCore and the Claude Agent SDK.

The answer is `linux/arm64`. The deployment checklist in the demo's LEARNINGS.md names that platform on the command line, through the `--platform linux/arm64` flag of `docker build`:

```bash
docker build --platform linux/arm64 -t <ECR_URI>:latest .
```

To match the checklist, the colleague's script needs that flag in its build step. `<ECR_URI>` is a placeholder for the ECR repository URI shown by `make show-config`, and the image is afterwards uploaded with `docker push <ECR_URI>:latest`.